Review season is approaching, and an HR business partner knows what it brings: managers who struggle to word feedback and who each follow the process differently. She wonders whether another company has used AI for this.

IG Group has, with Claude for Work. According to Anthropic's case study, Claude helps IG Group's managers align with the company's performance management approaches in two ways: it generates feedback templates, and it suggests effective language for different scenarios. Olga Pirog of IG Group called it a "seemingly simple use case" that has gained traction. She said several members of the executive committee use Claude to streamline performance reviews, and that they find it helpful because it handles nuances well and saves time while keeping a high quality bar.